**Q:** I'm new to writing up competition proofs. What sequence does the math-olympiad plugin want the ideas in?

**A:** Main statement first, then the one idea that makes it work, then the details. That is the "order" rule in the Presentation Pass Prompt of the math-olympiad plugin, from Anthropic's claude-plugins-official repository; a fresh subagent applies it to a proof that has already been verified. The rule also says to isolate the one genuinely clever step, and the prompt claims there is almost always exactly one. With that step set apart, everything else should read as obviously routine by contrast. The sequence in which the solver found the pieces is not the guide, since the prompt holds that discovery order is almost never the right reading order.